**I want Claude to pull tables out of PDF invoices and turn them into a slide deck plus a workbook. Since nothing can be installed in the sandbox, which libraries does it have to work with?**

The container for the Claude API's code execution tool comes with a file-processing set that covers this job. For PDFs there are pypdf, pdfplumber, pypdfium2, pdf2image, pdfkit, tabula-py, reportlab[pycairo] and Img2pdf. Spreadsheet work can use openpyxl, xlsxwriter and xlrd. Slides and documents are served by python-pptx and python-docx. Rounding out the group are pillow and pyarrow.

You're right about installation: the container is offline, so Claude can't add packages while it runs. To receive the deck and workbook, ask Claude to copy them into `$OUTPUT_DIR`, the directory whose top-level files are returned as `file_id` entries for the Files API.